**Over-correction in scvi-tools integration**

Over-correction is the integration problem in which a model removes too much variation, so biological signal is lost. The scvi-tools troubleshooting guide in Anthropic's Bio-Research plugin (anthropics/knowledge-work-plugins) lists three fixes: build a scANVI model from the scVI model using cell type labels, reduce model capacity to 10 latent dimensions, or register the batch column as a categorical covariate instead of passing it as `batch_key`.

```python
scvi.model.SCANVI.from_scvi_model(scvi_model, labels_key="cell_type")

model = scvi.model.SCVI(adata, n_latent=10)

scvi.model.SCVI.setup_anndata(
    adata,
    layer="counts",
    categorical_covariate_keys=["batch"]
)
```